**I return Claude's thinking blocks with every request and write no cleanup code. What happens to them, and can I override it?**

Skipping cleanup is fine on the Claude API, because the model decides which returned blocks stay in context. Each model has one of two defaults. Some, such as Claude Opus 5.6, keep thinking from all earlier turns. Others, such as Claude Haiku 4.5, keep only the turn in progress.

To override the default, use thinking block clearing. It works in either direction, so you can retain more thinking or less than the model would on its own, and it covers progress updates too. One side effect to expect: a cleared block makes cached messages miss from that block on.